An administrator looking for a toggle or a Microsoft Purview connection to enable file classification data in Anthropic's Compliance API won't need either. When members upload Word, Excel, PowerPoint, or PDF files to a chat or project, Anthropic takes the classification from the file itself. Eligibility is the real condition: this beta is for Claude Enterprise, and certain organizations are left out, for example those with zero data retention or a HIPAA-ready Enterprise plan. The classifications are Microsoft Purview Information Protection sensitivity labels, or MIP labels.